# Recipe: a booking assistant with two calendar tools (Python)

**Problem.** A remote Model Context Protocol (MCP) calendar server offers many tools, and a booking assistant should get only `search_events` and `create_event`.

**Solution.** Use the MCP connector, a beta feature of the Claude Messages API, through the Python SDK. Replace the URL and token with your server's values.

```python
client = anthropic.Anthropic()

response = client.beta.messages.create(
    model="claude-sonnet-5-6",
    max_tokens=1000,
    messages=[{"role": "user", "content": "Book a team lunch on a free day next week."}],
    mcp_servers=[
        {
            "type": "url",
            "url": "https://example-server.modelcontextprotocol.io/sse",
            "name": "google-calendar-mcp",
            "authorization_token": "YOUR_TOKEN",
        }
    ],
    tools=[
        {
            "type": "mcp_toolset",
            "mcp_server_name": "google-calendar-mcp",
            "default_config": {"enabled": False},
            "configs": {
                "search_events": {"enabled": True},
                "create_event": {"enabled": True},
            },
        }
    ],
    betas=["mcp-client-2025-11-20"],
)

print(response)
```

**Discussion.** The request describes the server twice, for two purposes. The `mcp_servers` entry holds the connection details. The `mcp_toolset` object in `tools` holds tool selection and tool settings, and its required `mcp_server_name` string ties it to the server entry. The two sides must pair up: a toolset may only name a defined server, and each defined server takes exactly one toolset.

The filtering comes from `default_config`, which turns every tool off, and from the two `configs` entries that turn the wanted tools back on.

The name `google-calendar-mcp` is short and uses only ASCII letters and hyphens; digits and underscores are also safe. A host-and-port label such as `localhost:8080` would be rejected on Claude Sonnet 5.6 and Claude Opus 5.6, because the colon is an unsupported character. If a running conversation already uses such a name, the migration guides for those two models explain how to rename the server.